**Q: What does the review-reputation skill in Anthropic's Small Business plugin actually get out of each kind of tool I connect?**

Each of the three backbone categories contributes something different. A CRM such as HubSpot or Salesforce supplies tickets and feedback. A payments connector such as PayPal or Stripe supplies disputes and refunds. A storefront such as Shopify supplies order history, meaning who bought what and when, along with fulfillment and refund patterns. For Shopify, the review-reputation skill pulls orders, fulfillment times and refunds and reads them as behavior rather than opinion: they record what happened with an order, not what a customer said about it. The skill covers the Shopify details in a separate file, `churn-signals.md`.